Some entries in Marcus's plugin catalog point at fixed commits in other people's repositories, and those commits fall behind as the authors keep working. He is tired of checking each one by hand. The `bump-plugin-shas` composite action in anthropics/claude-plugins-community addresses this job.

It is the maintenance loop among the repository's three plugin marketplace CI actions. It discovers stale external SHAs (the commit identifiers for external plugins), validates inline at the new HEAD, and opens one pull request. Marcus would have a single PR to review.

The action needs two write permissions: `contents: write` and `pull-requests: write`. It requires no secret. The other two actions, `validate-plugins` and `scan-plugins`, need only `contents: read`. Marcus should keep in mind that the repository's README marks it as deprecated, to be archived and then deleted.